Claude has spread unevenly through a media company: some editors use it individually, IT runs a managed rollout, and engineers have wired it into automated workflows. The security architect wants the same controls applied to all three. Glow ingests the activity feed of the Claude Compliance API to complete its picture of AI adoption and security posture across an organization's Claude workspace. That enables consistent governance and security controls across every form of Claude adoption, from individual users to managed deployments and agentic integrations.

For Claude Enterprise, the activity feed is a stream of events covering user logins, admin actions, and configuration changes. The company's Primary Owner alone can enable the Compliance API, at Organization settings > API. After an access key is created under Keys, the architect connects by following the Glow setup guide.